Picking a Claude Managed Agents session (beta) back up after a dropped connection follows a fixed order in C#: new stream, then status, then history. The stream must really be connected before the other reads, and plain `StreamStreaming` doesn't connect until reading starts, so the client goes through `WithRawResponse`:

```csharp
using var stream = await client.Beta.Sessions.Events.WithRawResponse.StreamStreaming(session.ID);
```

With that open, `(await client.Beta.Sessions.Retrieve(session.ID)).Status` gives the session's status. Only after that does the client page through past events with `(await client.Beta.Sessions.Events.List(session.ID)).Paginate()`.